Priya maintains a Go service at a logistics company that calls Claude to summarize delivery reports. The service depends on the Anthropic Go SDK, the client library published on GitHub as anthropics/anthropic-sdk-go. Her team has decided to move to version 2 of that library, and she has been asked to plan the work. Her first idea was to bump the dependency, fix whatever stopped compiling, and look through the repository for upgrade steps when she got stuck.

Anthropic publishes a migration guide for upgrading the Go SDK to version 2, and that guide lives in the Claude API docs. The migration notes inside the anthropic-sdk-go repository contain no upgrade steps of their own; they only direct readers to the Claude API docs. Priya should open the migration guide there and follow it to bring her service onto version 2.